**What to track when agents help customers fill in forms**

Whether co-browsing help pays off can be judged by how many customers abandon the form, how long completion takes, how many errors each form contains, and how satisfied customers are, measured by CSAT and NPS. The first three are set side by side for assisted and unassisted customers, with illustrative numbers given without citation, such as "47% faster" completion and "75% fewer errors". The list appears under "Key Metrics to Track" in the Form Completion Assistant use case for the Zoom Cobrowse SDK, part of the partner-built Zoom plugin in Anthropic's knowledge-work-plugins GitHub repository.